Samuel, an integrations developer at an agricultural supplier, wants an AI assistant on AWS to reach an MCP server by way of a gateway. He is matching his code's data classes to the API and needs the right names for each direction.

In the beta Claude Managed Agents API for Amazon Bedrock, an MCP server connection through a gateway has one type for requests and one for responses. To specify the connection, Samuel uses `BetaManagedAgentsGatewayMCPServerParams`, whose single form is `BetaManagedAgentsAWSAgentCoreGatewayMCPServerParams`. API responses return the connection as `BetaManagedAgentsGatewayMCPServer`, whose single form is `BetaManagedAgentsAWSAgentCoreGatewayMCPServer`.

He maps his outgoing class to the name ending in `Params` and his incoming class to the name without it.